**Moving one department at a time**

Ingrid owns the Claude Enterprise organization at a manufacturer with many departments. She wants tailored permissions per team but can't risk changing everyone's access in a single weekend, and she worries about locking herself out of features.

Built-in roles and custom roles can run side by side, which allows a gradual migration. Only members whose role is set to "Custom" are controlled by the group-and-role system, where groups are assigned to roles that list permissions. Members on User, Admin or Owner get their permissions directly from that built-in role and are unaffected by custom role permissions. Ingrid can set the engineers to "Custom" first, leave the other departments on User, and move them later. Her own access is safe too: Owners and Primary Owners aren't affected by custom role permissions and always have full access to all features.